**`APP_ID` and `APP_PRIVATE_KEY` for a custom GitHub App**

`APP_ID` and `APP_PRIVATE_KEY` are the repository secrets to add when the Claude Code GitHub Action authenticates to GitHub through a custom GitHub App. `APP_ID` is the app's ID, and `APP_PRIVATE_KEY` is the contents of its `.pem` private key file. A token step with `id: app-token` receives both, and the Claude step uses that step's output as `github_token`. The Claude step's cloud provider inputs are omitted here.

```yaml
- name: Generate GitHub App token
  id: app-token
  uses: actions/create-github-app-token@v2
  with:
    app-id: ${{ secrets.APP_ID }}
    private-key: ${{ secrets.APP_PRIVATE_KEY }}

- uses: anthropics/claude-code-action@v1
  with:
    github_token: ${{ steps.app-token.outputs.token }}
```